A community orchestra records its online masterclasses and streams them live. Yuki, the volunteer who codes the Linux client, wants to show when the recording or the stream changes state. In the Zoom Video SDK for Linux, such events go to `IZoomVideoSDKDelegate`, a C++ callback interface. The API reference in the partner-built Zoom plugin (anthropics/knowledge-work-plugins) groups three callbacks under recording and one under live stream:

```cpp
// Recording
virtual void onCloudRecordingStatus(RecordingStatus status,
                                   IZoomVideoSDKRecordingConsentHandler* pHandler) = 0;
virtual void onUserRecordingConsent(IZoomVideoSDKUser* pUser) = 0;
virtual void onHostAskUnmute() = 0;

// Live Stream
virtual void onLiveStreamStatusChanged(IZoomVideoSDKLiveStreamHelper* pLiveStreamHelper,
                                      ZoomVideoSDKLiveStreamStatus status) = 0;
```

Yuki reads the recording state from the `RecordingStatus` argument, which comes with a recording consent handler. `onUserRecordingConsent` passes one user. `onHostAskUnmute()` has no arguments and sits in the recording group although its name doesn't mention recording. The stream state arrives as a `ZoomVideoSDKLiveStreamStatus`, after the helper for RTMP live streaming.